# Design note: a wrapper layer around the Anthropic PHP SDK

This note records which versions of the Anthropic PHP SDK (anthropic-sdk-php) introduced the pieces used by an internal wrapper that sends requests, reports failures and inspects responses.

**Failures.** The wrapper is written in terms of exceptions. The SDK renamed errors to exceptions in 0.2.0 (2025-08-27) as a breaking change, so names from 0.1.0 are not used. To tell failures apart, the wrapper relies on the error type field of `APIStatusException`, which was added in 0.9.0 on 2026-04-01.

**Stopped messages.** Structured `stop_details` on message responses also came in 0.9.0. One later change applies to beta code: in 1.25.0 (2026-12-22), `stop_details` became a union in the beta types, so its type must be checked before a refusal's fields are read.

**Request options.** `RequestOptions` moved to builders in 0.3.0 (2025-09-02), another breaking change, and the wrapper follows that style. Streams and pages were exposed in the public namespace in that release, which lets the wrapper refer to them. Support for the code-execution-2025-08-26 tool dates from 0.3.0 too.

**Raw access.** Version 0.5.0 (2026-01-30) split services into normal and raw types and added `BaseResponse`, a class for accessing raw responses. It also brought idempotency header support, and it let setters accept both arrays and model class instances, so callers of the wrapper may supply either.

**Bedrock.** Should the wrapper target Bedrock with an API key, that form of authentication was added in 0.9.0 as well.

**Decision.** The newest requirements are the error type field and `stop_details`, so the wrapper sets 0.9.0 as its minimum SDK version.